**Executor habits and the prompts that correct them**

The advisor tool lets an executor model, which does the task, consult a higher-intelligence advisor model partway through generation. It is in beta (header `advisor-tool-2026-03-01`) on the Claude API, Claude Platform on AWS, and Claude Models on Google Cloud (Anthropic managed). How often an executor asks for advice depends on the model, so the right system prompt depends on which model executes and what work it receives.

Claude Haiku 4.5 interprets the default advisor guidance cautiously and consults seldom. For research and lookup, that restraint is appropriate. For coding it costs quality, because an early consult there reliably repays its price. Anthropic therefore publishes an alternative prompt block for Haiku executors whose work is predominantly coding or writing. On an internal coding benchmark, a close variant of that block lifted Haiku pass rates by roughly 7.5 percentage points over the built-in default. On an internal browse-comprehension benchmark (n = 1,266), a close variant lowered accuracy by roughly 4 percentage points relative to the same default.

Opus executors, which Anthropic's guidance treats as a family without naming a version, begin from a different position. They typically call the advisor at a suitable rate with no added prompting. A short checkpoint block exists for them, but it is a remedy for an observed fault. In Anthropic's testing, a close variant improved pass rates on under-calling tasks by roughly 7 to 10 percentage points, and it also pushed Opus to consult on tasks whose opening move required no planning. On a mixed workload the net effect came out roughly flat. The checkpoint belongs in an Opus system prompt only after you have seen the executor skip consults that would have helped.